A chat that you plan to return to many times needs to be quick to locate. Learners in AI Fluency for Scientists (beta) on Claude Academy face this, since they use a single conversation for most of the course. On claude.ai the solution is to rename the conversation, for example to "AI Fluency course chat," and to pin it in the Claude sidebar.